**How to find the calls that still wait on you after a reconnect**

This procedure is for a client that lost its connection to a Claude Managed Agents session with async tools (beta, header `managed-agents-2026-04-01`). A thread is the primary agent's or a subagent's line of work in the session. Calls can wait on your client while a thread is `running`, so the latest idle event might leave some out. Build the list from the event history.

1. **Read everything.** List the session's threads, then list each thread's events from the start. Resuming after the last event that you read is unsafe, because an earlier event can become readable after a later one.
2. **Collect candidates.** Take the custom tool calls, plus the calls whose `evaluated_permission` is `ask`. Java and PHP name the field `evaluatedPermission`; C# and Go name it `EvaluatedPermission`. Store one entry per call, since the primary thread lists its subagents' calls too.
3. **Remove answered calls.** A call with a result on the thread that made it is done. Remove a built-in or MCP call as well if it has a confirmation on that thread.
4. **Remove calls from `terminated` threads.** Such a thread takes no more input.
5. **Remove calls that the server will close.** If an idle thread's latest `session.thread_status_idle` event has `retries_exhausted`, its calls are closed when it next runs. Pair events with threads through `session_thread_id` (Java `sessionThreadId`, PHP `sessionThreadID`, C# and Go `SessionThreadID`).

Check what remains against your record of started calls, and then answer those calls.